The sox-testing skill belongs to the Finance & Accounting plugin, published in Anthropic's GitHub repository anthropics/knowledge-work-plugins. Its outputs are sample selections, testing workpapers, control assessments and testing templates for SOX 404 internal controls over financial reporting. The skill assists with SOX compliance workflows but does not provide audit or legal advice. Qualified financial professionals should review every workpaper and assessment it generates before that material is used in audit documentation.